**Q: Zoom web SDK gives me error 2 on join. Cause?**

Code `2` is MEETING_NOT_INIT, which means the meeting was not initialized. The fix is to call `init()` before `join()`. That advice comes from the error-code reference for the Zoom Meeting SDK for Web in the Zoom plugin, a Claude plugin in Anthropic's knowledge-work-plugins repository.

Two other codes share the general range of 0-2. Code `0` is SUCCESS, meaning the function was invoked successfully and nothing needs fixing. Code `1` is FAIL, a general function error, and the reference suggests checking your parameters and the state of the SDK.